A project coordinator at a nonprofit, Siobhan, tracks the Claude Enterprise rollout on a shared board. One card says a volunteer IT helper owns a setup task, yet the helper insists it was taken back from him days ago.

Her technical colleague can settle it with the Compliance API. When the delegation of a Claude Enterprise admin setup checklist step is cancelled, the activity feed records `admin_setup_checklist_step_delegation_cancelled`:

```http
GET /v1/compliance/activities?activity_types[]=admin_setup_checklist_step_delegation_cancelled
```

The record's `step` string names the checklist step whose delegation was cancelled, and the optional `created_at` shows when that happened. It also includes an `actor` object. To see who had been given the step in the first place, the colleague reads the `admin_setup_checklist_step_delegated` activities with the same `step`, since those carry `delegate_user_id` or `delegate_email`.